Subsection 9.4.3, Analysis of the Secondary Endpoint(s), in protocols from Anthropic's clinical-trial-protocol skill (anthropics/healthcare) covers 2 to 5 secondary endpoints. Each is analyzed in the Intent-to-Treat (ITT) population by ANCOVA, logistic regression or Cox regression, and the treatment effect is reported as a mean difference, odds ratio or hazard ratio with a 95% CI and p-value. The multiplicity strategy is one of three options: hierarchical testing in a specified order, no adjustment (exploratory), or Bonferroni/Holm adjustment.